HubSpot, Ramp, and Webflow are Claude customers that Anthropic named on June 18, 2026 as being among the organizations deploying centrally managed connections across their teams. What they were rolling out was enterprise-managed auth, which lets admins authorize MCP (Model Context Protocol) connectors through their organization's identity provider.